**What `workflow_run.phase_ended` cannot prove**

`workflow_run.phase_ended` does not say whether a phase's work completed. A phase is a named stage of a workflow run, the execution of a multi-agent program an agent wrote in Claude Managed Agents (beta). The event is sent when the workflow leaves a phase, and also when the run's end closes a phase that was still open. What you can rely on is ordering: each phase that started has ended before the run's `workflow_run.status_ended`.